The claude.ai Team plan doesn't include the Admin API. Because the Claude Code Analytics API is made up of Admin API endpoints, an organization on the Team plan has no way to call it for daily Claude Code usage metrics. A route remains open when the same company has a Claude Console organization, since the Admin API can be used with that Console organization.